The cash flow reference format in the `financial-statements` skill, from the finance plugin of Anthropic's knowledge-work-plugins repository, gives investing and financing activities their own blocks. Investing covers property and equipment, investments and acquisitions, while financing covers debt, common stock and dividends. Each block ends with a catch-all line and a net cash total:

```
CASH FLOWS FROM INVESTING ACTIVITIES
  Purchases of property and equipment
  Purchases of investments
  Proceeds from sale/maturity of investments
  Acquisitions, net of cash acquired
  Other investing activities
Net Cash Provided by (Used in) Investing Activities

CASH FLOWS FROM FINANCING ACTIVITIES
  Proceeds from issuance of debt
  Repayment of debt
  Proceeds from issuance of common stock
  Repurchases of common stock
  Dividends paid
  Payment of debt issuance costs
  Other financing activities
Net Cash Provided by (Used in) Financing Activities
```